**Page numbers in `page_location` citations**

A `page_location` citation is what the Claude API returns when a PDF document is cited. It includes page numbers showing where the information was found, exposed as `start_page_number` and `end_page_number`. The numbering is 1-indexed, meaning that the first page of the PDF is page 1 and not page 0. In Python, the Claude Cookbook reads the fields after checking the citation's type:

```python
if citation.type == "page_location":
    print(citation.start_page_number, citation.end_page_number)
```